Each hackathon that a robotics company hosts gets its own corner of the company's Anthropic organization, set up by hand on Friday and forgotten by Monday. The developer who runs the events wants setup and teardown scripted.

Those corners are workspaces, which Claude Platform's Admin API manages at `/v1/organizations/workspaces`. In the Python SDK (releases from August 26, 2026 on), `client.beta.organization.workspaces` provides `create`, `retrieve`, `list`, `update` and `archive`. The Friday job calls `create`; the Monday job finds the event's workspace with `list` and calls `archive`.

```python
for ws in client.beta.organization.workspaces.list():
    print(ws)
```

The `ant` CLI covers the same resource with `ant beta:organization:workspaces create|list|update|archive`. Fetching a single workspace uses `retrieve` in the SDK. An Admin API key in `ANTHROPIC_API_KEY` authenticates both tools.